For interactive widgets rendered inline in chat (forms, pickers, confirm dialogs), Anthropic's mcp-server-dev plugin provides the `build-mcp-app` skill, and that skill's `SKILL.md` and `widget-templates.md` reference both name a fixed package version for use from a CDN. The version is 1.2.2, last verified in 2026-03 according to the plugin's version-pins table, and the package is `@modelcontextprotocol/ext-apps`, written in full as `@modelcontextprotocol/ext-apps@1.2.2`.